The "Model Context Protocol" (MCP) module of the Claude Academy course "Claude with Amazon Bedrock" opens with Introducing MCP. Its lessons go on to MCP clients, project setup, defining tools with MCP, the server inspector, implementing a client, defining resources, accessing resources, defining prompts and prompts in the client. An MCP review and a quiz on the Model Context Protocol close it.